A consultant setting up a client's Macs had typed `localhost` into the return address for sign-in out of habit. When users logged in, their browser showed `AADSTS50011`. The client runs Claude Desktop on 3P with Microsoft Foundry, with `inferenceFoundryAuthFlow` set to `browser`.

In the browser flow, `AADSTS50011` shown in the browser means the redirect URI is missing from the app registration or does not match. The consultant opens the registration under **App registrations** in the Microsoft Entra admin center, goes to **Authentication > Mobile and desktop applications**, and adds:

```
http://127.0.0.1/callback
```

The address must be the literal `127.0.0.1`, not `localhost`. With the broker flow, the same code is handled separately, in the OS identity broker troubleshooting steps.